Felipe coaches his team on working with remote sessions and wants to see who approves one call at a time and who grants broader permission. So far he has been guessing from how rarely new permission requests appear.

The reach of each approval is recorded in `scope`, returned by the Compliance API's remote session messages endpoint (`GET /v1/compliance/apps/sessions/remote/{claude_remote_session_id}/messages`) on Control blocks (`type: "control"`) with `subtype` `permission_response`, the answer to a request to call a tool:

- `once`: this call.
- `session`: later calls of the tool in this session.
- `site`: later calls for one website.
- `always`: the user's other sessions too.
- `other`: more than this call, in another way.

The field is null on a deny and when the reach is not known, so Felipe should not read null as `once`. More values may be added.